**Getting a retrieved passage in front of Claude**

After a vector database has found the stored chunk of text closest to a user's query, that chunk still has to reach Claude. A developer delivers it by writing a single prompt that holds both the user's question and the best-matching chunk. A chunk here is a manageable piece of a larger document. The Claude Academy course on Claude with Google Cloud's Vertex AI calls this work "Build the Final Prompt," the sixth and last step of a retrieval-augmented generation (RAG) pipeline.